Agentic systems call for four things, in Anthropic's view: cryptographically rooted identities, per-task scoping of permissions, protection of memory against poisoning, and defensive operations that keep pace with autonomous attackers. These give new shape to an approach that Anthropic regards as a proven foundation for security leaders and summarizes as "trust nothing, verify everything, and assume breach has already occurred." That approach is Zero Trust, and the adaptation is described in "Zero Trust for AI agents," published May 27, 2026.